# Design note: when three configuration keys apply in Claude Desktop on 3P

A configuration for Claude Desktop on third-party (3P) can contain keys that the app reads in one state and ignores in the others. The state depends on Unified Claude and on the key `desktopHome`.

**State A: Unified Claude on.** This is the default. Users get chats and tasks as one combined experience.

**State B: `desktopHome` set to `off`.** Unified Claude is off, and the Claude tab is absent for users.

In states A and B, the values of `coworkTabEnabled`, `chatTabEnabled` and `chatAdvancedFileAnalysisEnabled` are ignored. In state A, a device that can run Claude's virtual machine has advanced file analysis (code execution in a local sandbox during Chat) even if `chatAdvancedFileAnalysisEnabled` is `false`. Adding `"Bash"` to `disabledBuiltinTools` disables it, and that entry also stops shell commands in tasks and Code sessions.

**State C: `desktopHome` unset and Unified Claude off.** Some earlier versions of Claude Desktop can be in this state. Here `chatAdvancedFileAnalysisEnabled` is the switch for sandbox code execution. It defaults to off, and it covers attached files plus, for a conversation inside a project, files in the project's folders. It does nothing unless Chat is enabled.

State C has one special rule. If `isClaudeCodeForDesktopEnabled`, `chatTabEnabled` and `coworkTabEnabled` are all left off, the app does not honor the `false` in `coworkTabEnabled`, and it shows a validation warning.